Duplicate messages keep landing in a team chat channel. A bot relays output from a Claude Managed Agents session, and each time its Java process reconnects, a few updates that already appear in the session's history arrive again on the live stream.

A `HashSet<String>` of event IDs removes them. Fill it from history, then rely on `add` returning false for an ID already present. This Anthropic Java SDK code (beta API; direct stream iteration needs 3.3.0+) sits inside the try block that has already opened `stream` with `streamStreaming(session.id())`:

```java
var seenEventIds = new HashSet<String>();
for (var past : client.beta().sessions().events().list(session.id()).autoPager()) {
    Optional<Map<String, JsonValue>> obj = past._json().orElseThrow().asObject();
    seenEventIds.add(obj.orElseThrow().get("id").asStringOrThrow());
}
for (var event : stream) {
    Optional<Map<String, JsonValue>> obj = event._json().orElseThrow().asObject();
    if (!seenEventIds.add(obj.orElseThrow().get("id").asStringOrThrow())) continue;
    // relay the new event
}
```

`JsonValue` comes from `com.anthropic.core`. The single `continue` line both tests for a repeat and remembers each new ID.